**Recent activity missing from the analytics dashboard**

Up to two days can pass before new activity in the unified Claude experience reaches a Team organization's analytics dashboard. An owner who turns on this merged chat and Cowork experience and sees no numbers the same afternoon may simply be inside that window. Waiting a day or two gives members' activity time to appear under Chat and Cowork unified.